Task success rose +10.1% on pptx and +8.4% on docx in Anthropic's internal file generation benchmarks, according to its May 19, 2026 announcement. In testing, the company also saw an improvement of up to 10 points in task success compared with a standard prompting loop, and the hardest problems gained the most. Anthropic attributed these results to outcomes, the feature of Claude Managed Agents that has an agent work toward a rubric while a separate grader evaluates its output.